**Q: What gives away that an MCP tunnel in claude.ai was created back in the research preview?**

Look at the tunnel's page, which an Owner or Primary Owner of your Claude Enterprise organization opens from **Organization settings > Tunnels**. Any one of these signs marks a research preview tunnel:

- The page shows a **Beta** badge.
- The page shows **Beta token**.
- The page has no **Connect tokens** section.

For a tunnel like that, read the guidance on upgrading from research preview first, before you start on expiry tracking and renewal checks. The one thing that goes ahead of it is a leaked credential: respond to the leak before anything else, even on a research preview tunnel.